**If a site isn't blocked, does that mean it was approved for agents?**

*My Claude Managed Agents agent reached an obscure domain under `unrestricted` networking, so I figured it had passed some vetting.*

Reachable only means the host is absent from the general safety blocklist. With `unrestricted` networking in a cloud environment, sandbox code can send requests to any host on the internet apart from the ones on that list. A blocklist names what is refused, while an allowlist names what is permitted, and this one is strictly the first kind. It doesn't limit which other sites the agent reaches, and it doesn't limit what the agent does once there. To pick the destinations yourself, use `limited` networking and fill in `allowed_hosts`. Managed Agents is currently in beta.